**Our Claude-routed queue shows 8 percent of tickets reassigned and 23 percent bumped up to tier 2. Which number should worry me?**

The 23 percent. Tickets moved to a higher support tier make up your escalation rate, where the target is below 20 percent and best-in-class systems reach 10 percent or less. Tickets reassigned after the initial routing make up your rerouting rate, and 8 percent already clears the target of below 10 percent, although top performers get to 5 percent or less. Both metrics say something about the first routing decision: a low rerouting rate suggests it was accurate, and a low escalation rate often indicates the same. "Often" matters there, since the link is a tendency and not a certainty.